A business owner cannot be expected to know that emailing guessed addresses puts the sending domain at risk, so Claude is told to raise it before anything goes out. It reports how many contacts are inferred and not verified, advises confirming those first, and explains that bounces at volume damage the domain for months, customer mail included. The owner then decides whether to approve every contact or only the verified ones. These steps are laid down in outreach-composer, a skill in Anthropic's Small Business plugin.